A museum registrar needs an old condition report for a painting that is going out on loan. She remembers roughly what it said but not which folder holds it, and she wants to know what an AI agent could use to find it and bring it up. The museum stores its records in Egnyte.

The Egnyte MCP server, listed in the Claude marketplace, offers 24 tools, which are named operations that an AI agent can call. Six of them concern search and retrieval:

- `search`
- `advanced_search`
- `fetch`
- `get_file_content`
- `list_filesystem_by_path`
- `get_download_url`

These match the listing's statement that the server enables AI agents to securely search, retrieve, and analyze content stored in any Egnyte domain. The registrar can see the full set of 24 names, and the "Add to Claude" button, at claude.com/marketplace/plugins/egnyte.